To get more detail while debugging Claude's link to a ski resort's lift-status server, an engineer types `loglevel: debug` into the proxy's configuration and applies the change. Now the proxy doesn't come up at all.

The cause is the spelling. `mcp-proxy`, the proxy in the Claude Enterprise MCP tunnel stack, refuses to start when its configuration contains a key that it doesn't recognize. The correct name is `log_level`, which accepts `debug`, `info`, `warn` or `error`, with `info` as the default.

```yaml
log_level: debug
```

The other fields are `routes`, `upstream.allowed_ips`, `upstream.tls.ca_file` and `upstream.tls.include_system_cas`. Each dot in those names marks one level of nesting, so `upstream.allowed_ips` means an `allowed_ips` key indented under `upstream`. All five fields control `mcp-proxy` itself. If the resort also has a forward proxy on its network, these fields don't configure it.